**Questions and answers: when Claude Opus 5.6 writes too briefly**

*Does Claude Opus 5.6 write less than its predecessor?*
Its prose is more concise than that of Claude Opus 5.5. Only rarely does this become a problem, when detailed work such as legal review comes out too terse.

*What should an application on the Claude API do about it?*
Add an instruction to the system prompt that forbids self-imposed length targets and dropped points:

```text
Do not set yourself a word, page or item target. Keep each point tight, but never shorten the work by leaving points out: the reader uses it as the full record and will not re-read the sources, so anything omitted is lost to them. Keep any summary short and let the body run as long as the material needs.
```

*Should every prompt include it?*
No. Completeness of legal work improved in Anthropic's testing of Claude Opus 5.6, but legal and research responses cost 15–25 percent more and ran 25–35 percent longer. Reserve it for cases that need the detail.

*Does the concision extend to compaction summaries?*
Anthropic observed the opposite there. With compaction, the beta feature that summarizes a conversation, Claude Opus 5.6 wrote longer summaries than Claude Opus 5.5. A `max_tokens` of 4,096 often left long conversations with no summary. Allow at least 16,000, or at least 64,000 with streaming when effort is `xhigh` or `max`.